Three staff members take turns writing posts for a bookshop, and the owner, Mei, has heard that some sound machine-written while others seem to come from different people. The audit in the Antwork plugin for Claude has a read-only analysis agent for each complaint. Per the marketplace listing, `antwork-content` owns Content Quality: hook strength, CTA (call to action) presence, hashtag use, character-limit fit and AI "tells" in the actual copy. The machine-written feel belongs under those tells. The `antwork-voice-analyst` agent owns Voice Consistency, which includes whether each account's posts read as one recognizable author. That is the check for Mei's second complaint about the rotating writers.